`(esc to cancel)` ends the line that Claude Code's `/ship` shows in a terminal to announce its next action. After you press Enter, the line appears before the commit and again before the push, saying what's about to happen. Press `Esc` within a few seconds to cancel. Otherwise `/ship` continues automatically, and it can commit, push, and open the pull request as you.